**Where Claude Code's managed settings parse error appears**

`Managed settings document could not be parsed as a JSON object`, the Claude Code error for a deployed policy document that isn't a parseable JSON object, shows up across many ways of running the tool. It appears in interactive sessions, `claude -p`, Agent SDK sessions, background sessions, and most subcommands, including `claude doctor`. It concerns parsing only. A document that parses but has a schema problem doesn't produce this error.